**A while back I put `mcp__memory` in `disabledBuiltinTools` to block an MCP server we had named "memory." I'm assuming that entry still only affects that server in Claude Desktop, right?**

No, it now does more than that. In Claude Desktop on third-party (3P), the deployment where your organization sends inference through a provider it configures, the `mcp__memory` entry also turns off Claude's memory outside Code in version 19.9903.0 and later. Anthropic noted this on Dec 10, 2026, when it announced memory controls that use this same entry. An `mcp__memory` entry you added earlier for an MCP server named memory therefore has both effects on those versions. If you meant to block only the server, check `disabledBuiltinTools` and decide whether losing Claude's memory outside Code is acceptable.